Someone who has built an HTML page in Claude and wants a link to give to others can use a plugin made for that step. It publishes any HTML created in Claude as a sharable link. The plugin is called Send, it appears in the Claude marketplace on claude.com, and it carries the tagline "Create HTML in Claude. Share it with Send."